On her first week at a large company, Beatriz signs in at claude.ai/code and gets a page that reads "Claude Code isn't available on your account." The teammate at the next desk uses it daily, so she wonders whether something is broken.

The message is about her seat: in the organization that's currently selected, her seat doesn't include Claude Code. Enterprise users get cloud sessions only with a seat that includes it.

There are two ways forward. If Beatriz belongs to another organization, she can click **Switch organization** on that same page. If she doesn't, she asks an Owner of the organization to assign her a seat that includes Claude Code.